**Worked example: reviewing an Anthropic Sandbox Runtime policy**

A developer uses Anthropic Sandbox Runtime (`srt`), a tool that restricts a process's filesystem and network access, to run a build command. The draft `~/.srt-settings.json` reads:

```json
{
  "filesystem": {
    "denyRead": [],
    "allowWrite": ["~"],
    "denyWrite": []
  },
  "network": {
    "allowedDomains": [],
    "deniedDomains": []
  }
}
```

The developer plans two additions: a wildcard entry in `allowedDomains` for a third party's domain, and `/var/run/docker.sock` in `allowUnixSockets`.

**Write access.** Allowing the home directory is overly broad, since that is where `.bashrc` and `.zshrc` live. Writable shell configuration files, like writable system configuration directories or directories holding executables in `$PATH`, can lead to code execution in another security context when other users or system processes access them. The developer narrows the entry to `"allowWrite": ["."]`.

**Trust in the domain.** The `srt` filter decides which domains a process may connect to and does not otherwise inspect traffic crossing the proxy. Whether the third party is trustworthy is the developer's responsibility to judge.

**The wildcard.** The developer does not control that domain's DNS, so a name under it could be aimed at services on the LAN. The resolved-address check already refuses loopback, link-local and the host's own addresses, but other private ranges are covered only if listed in `deniedResolvedAddresses`. The developer lists the LAN's range there.

**The socket.** Access to `/var/run/docker.sock` would effectively grant access to the host system through the Docker socket, which amounts to a sandbox bypass. Every allowed Unix socket deserves careful consideration, and the developer leaves this one out.